Access to ClickHouse Cloud data is not limited to the agents that users build within that analytical database service. Other AI agents can query the same data too. The route they use is ClickHouse's MCP (Model Context Protocol) server, which the ClickHouse Cloud listing in the Claude Marketplace names for this purpose.